**What protects webhook delivery in MCP Events? Can I register a plain http callback?**

A plain `http` URL won't do, because callback URLs must be `https`. In the webhook mode of MCP Events (the Beta extension `io.modelcontextprotocol/events`), a client registers its callback with `events/subscribe` and the server POSTs events to it. Four protections apply:

- Deliveries are signed with HMAC signatures following [Standard Webhooks](https://www.standardwebhooks.com/).
- The callback URL has to use `https`.
- The server verifies an endpoint before it delivers anything there.
- The server validates destination IPs to prevent SSRF (server-side request forgery).

The payload inside a signed delivery is still untrusted external data, so sanitize or sandbox it before a model sees it.